**Worked example: reviewing a Zoom Contact Center app's scope list**

Suppose an app produces performance summaries, changes agents' statuses in bulk and edits variables. Its developer proposes four classic OAuth scopes, the named permissions that Zoom associates with groups of APIs:

```
contact_center_report:read:admin
contact_center_user:write:admin
contact_center_variable:write:admin
contact_center_recording:write:admin
```

Each line can be checked against `classic-scopes.md`, the scope reference in the Zoom plugin for Claude.

**Line 1 fits.** The report scope covers seven historical dataset APIs: engagement, disposition, queue performance, flow performance, agent performance, agent timecard and outbound dialer performance. It also lists historical queue, detail, queue's agents and agent-by-queue reports, along with agent leg, agent status history and agent time sheet reports.

**Line 2 fits and reaches further than the task.** Batch update user status and Update a user's status are there. The scope, "View and manage all contact center user's details", also covers creating, updating and deleting profiles one at a time or in batch, assigning and unassigning inbox access users, and Command control of a user.

**Line 3 fits for editing.** It creates, updates and deletes variables and variable groups. The APIs that read them (Get a variable, List variables, Get a variable group, List variable groups) are listed under `contact_center_variable:read:admin`, so an app that displays current variables would add that scope.

**Line 4 matches none of the app's tasks.** Its description speaks of managing all recording information, but its four APIs are Delete a recording, Delete engagement recordings, Delete queue recordings and Delete a user's recordings. The app deletes no recordings, so the line can be dropped.